Two hundred wallets is the cutoff for checking an on-chain batch against what Tres Finance already holds. Above that size no API lookup is made, and the preview carries a note instead. At or below it, Claude sends the addresses in `internalAccount(identifier_In: [...]) { results { id name identifier parentPlatform } }` and compares rows by a key made of the lowercased address, a `|`, and the uppercased network: `identifier.toLowerCase() + "|" + parentPlatform.toUpperCase()`. The rule is part of `tres-wallets-upload`, a skill in the TRES Finance plugin for Claude Code.